Error handling for Create a plugin and Create a version in the Claude Plugins API assigns a next step to each response:

- `400`, `401`, `403`, `413`: fix the cause.
- `429`: wait for the time in `retry-after`, then send the upload again.
- `404`: check the IDs sent and the other causes of a `404`; if none fits, handle it as a `5xx`.
- `409 plugin_name_taken`: first check whether your own earlier attempt created the plugin.
- No response, or a `5xx` other than `registration_pending`: find out whether the upload was stored.

These steps assume one request; SDK retries can send several.